A logistics vendor runs a shipment-status feature that shows only facts about a user's own deliveries, with that limit enforced in the product. It is a non-promptable offering, meaning the product reliably limits instructions to Claude, output, or both. The team knows that Enterprise Frontier Safeguards (EFS) on Claude Platform lets such an offering serve all its end customers. Now they're considering Claude Platform on AWS, and also zero data retention (ZDR).

Who has to be eligible depends on what is offered and where, so the team checks each case:

- For EFS on a cloud platform, Claude Platform on AWS included, start with the requirements for each kind of offering, promptable and non-promptable.
- For ZDR, which is relevant on certain models, ask the Anthropic account team how the eligibility check applies.